**Q: My Admin API key has `read:plugins`. I passed our sister organization's ID as `organization_id` to fetch one of their plugins and got a 404. The ID is definitely right, so is this a bug?**

This is the expected result. On the Get Plugin endpoint, `GET /v1/organizations/plugins/{plugin_id}`, reading a different organization is reserved for a `read:org_audit` or `read:compliance_org_data` key that was created for all of a parent organization's linked organizations. Every other key, yours included, may pass only its own organization's ID in `organization_id`, and naming another organization returns a 404.

To reach the sister organization, you need such a parent-wide key, and that organization must be a child of the key's parent with the Plugins API available. Availability means Claude Enterprise without HIPAA readiness enabled. Note that `read:compliance_org_data` is accepted only while the Compliance API is enabled.